**Where does the "are you sure?" step go in an agent loop for Claude's browser use tool? Once per response seems simplest.**

Put it in your executor, the code that runs Claude's calls, and evaluate it ahead of every single call. One turn from `browser_toolset_20260801` can hold several calls, for example a `type` that fills a message box followed by a `left_click` on Send. A check placed only at the start of the turn can let the second call through unexamined.

The check should bring in a person for consequential actions and for anything that needs affirmative consent. Purchasing, modifying accounts, messaging, and accepting terms all belong on that list. When the next call would do one of those things, hold it until a human confirms.